**What exactly is a `project_doc`?**

*New to the Claude Compliance API. Some attachments are typed `project_doc`. Are those only notes that someone typed in by hand?*

The type is broader than that. A `project_doc` is a plain-text document attached to a claude.ai project, and its MIME type is always `text/plain`. It also covers documents that claude.ai converts to text at the moment they are added to a project, with Word files as one example.

An entry from List project attachments looks like this:

```json
{
  "id": "claude_proj_doc_01YnT8sBcWvUtXzQpMkRfDgH",
  "created_at": "2026-04-10T08:09:11Z",
  "filename": "requirements.md",
  "mime_type": "text/plain",
  "type": "project_doc"
}
```

IDs for this type start with `claude_proj_doc_`. To read the text, call Get project document content rather than Download file content, which serves `project_file` entries. The endpoint is for Claude Enterprise organizations only.